Debug traces from a greenhouse climate agent show two replies of similar shape: a server-side step with no result beside a request for the agent's sensor reader. In one, Claude asked for the reading itself. In the other, a script Claude wrote did.

The `caller` field on the client `tool_use` block identifies the second case on the Claude API. With programmatic tool calling, the call comes from code running in the `code_execution` tool, and `caller` names the `code_execution` block that made it.

The state differs accordingly. A server tool that Claude called directly alongside a client tool is deferred and has not run. Under programmatic tool calling, the code has already started and is paused, so sending `tool_result` blocks resumes it. The user message is the same in both cases, but the programmatic one also passes back the `id` from the response's `container` field.